**Cross-platform and Windows-only controllers under IMeetingService, compared**

In the Zoom Windows Meeting SDK, the controllers below `IMeetingService` fall into two groups, according to the singleton hierarchy guide in the partner-built Zoom plugin (Anthropic's knowledge-work-plugins repository). One group is available on all platforms. The other is guarded by `#if defined(WIN32)` and exists only on Windows. A leaf, in this comparison, is an interface with no helpers beneath it.

*All platforms.* The cross-platform leaves are `IMeetingAudioController`, `IMeetingShareController`, `IMeetingChatController`, `IMeetingRecordingController`, `IMeetingParticipantsController`, `IMeetingWaitingRoomController`, `IMeetingWebinarController`, `IMeetingRawArchivingController`, `IMeetingReminderController`, `IMeetingEncryptionController`, `IMeetingConfiguration` and `IListFactory`, which is marked as a utility.

*Windows only.* Live streaming, Q&A and interpretation all sit on this side. A stream is started through `IMeetingLiveStreamController`, questions are added through `IMeetingQAController`, and interpretation is enabled through `IMeetingInterpretationController`, each one step below `IMeetingService`. Further Windows-only leaves are `IMeetingUIController`, `IMeetingRemoteController`, `IMeetingH323Helper`, `IMeetingPhoneHelper`, `IClosedCaptionController`, `IZoomRealNameAuthMeetingHelper`, `IMeetingSignInterpretationController`, `IEmojiReactionController`, `IMeetingAANController`, `IMeetingWhiteboardController`, `IMeetingDocsController`, `IMeetingPollingController`, `IMeetingRemoteSupportController`, `IMeetingIndicatorController` and `IMeetingProductionStudioController`.

*A mixed case.* `IMeetingVideoController` is itself listed among the cross-platform controllers, yet its three Level 3 leaf helpers are not labelled alike. `ISetVideoOrderHelper` and `ICameraController` are marked as Windows, while `IMeetingCameraHelper` carries no such mark. The platform label of the video controller therefore does not settle the label of each helper under it.